**Claude Meetings: an assistant inside the call**

Claude Meetings is a product that Anthropic introduced in beta on November 12, 2026. It puts Claude into a video call as a visible participant that follows the conversation and begins work while the meeting is still under way.

Joining is announced. Claude shows up among the participants and posts a notice in the call's chat. From the call it keeps three kinds of record: a transcript, a summary and screen descriptions. Audio is not saved.

During the call, Claude builds artifacts with the team. An artifact here means something Claude makes in the meeting, such as a doc or a whiteboard. Claude works on these live, and teammates on the invite can refine them as the discussion continues. Claude also writes the notes and action items, so no one on the call has to take them.

Each meeting gets its own page in claude.ai, which holds the notes, the transcript and anything Claude built. Access follows the invite: people from the organization who were invited can see the page and edit what Claude made. The meeting can also be shared from that page with others in the same organization.